Amazon Bedrock and Amazon Bedrock (bedrock-runtime) share ten models on which interleaved thinking is available in the Messages API. Interleaved thinking lets Claude reason about a tool result before its next call or its answer. The common models are Claude Fable 5.1, Fable 5, Mythos 5.1, Opus 5.5, Opus 5, Opus 4.8, Opus 4.7, Sonnet 5.5, Sonnet 5 and Haiku 5.5. Managed Agents isn't listed for this feature on either of the two platforms.